**Q: HCPCS Level II lookup in the procedure-coding skill: which tools, which date?**

Two tools and one date. HCPCS Level II codes are one letter plus four digits and cover supplies, devices and non-physician services that CPT does not. For these, the procedure-coding skill in Anthropic's anthropics/healthcare repository tells Claude to call `search_codes` with the name of the supply, device, drug or service, passing the encounter date as `as_of`. Claude then confirms the candidate code with `validate_code`, using the same `as_of` value. Both tools belong to the `hcpcs_codes` MCP connector, which the skill's README lists as required for Level II coding; the skill will not propose Level II codes from memory.